`--lifeline-fd <fd>` and `--ca-fd <fd>` are inherited-descriptor flags of `srt-proxy`, the standalone HTTP proxy of Anthropic's Sandbox Runtime (srt). The lifeline is the read end of a pipe that the host holds; when the pipe ends, the proxy shuts down. The CA descriptor supplies the certificate authority used for TLS termination, as a PEM private key and certificate, and the proxy reads it to EOF. If `--ca-fd` is not given, every CONNECT request is refused.

```sh
# fd 3: lifeline, fd 6: CA pipe
srt-proxy --lifeline-fd 3 --listen-fd 4 --decider-fd 5 --ca-fd 6
```